# Questions about personal, machine-wide files in Claude Code

**What is `~/.claude.json`?**
It is a global-only file containing app state, account details, UI toggles and personal MCP (Model Context Protocol) servers. It has no project version and is not committed.

**The file is missing. Do I have to create it?**
No. Claude Code creates `~/.claude.json` when you start a session or run a subcommand:

```bash
claude auth status
```

**I ran `claude --version` and it still isn't there. Why?**
Neither `--version` nor `--help` triggers creation of the file.

**Should an MCP server go in `~/.claude.json` or `.mcp.json`?**
That depends on who uses it. A server that connects the whole team to an external tool goes in `.mcp.json`, which is project-only and committed. A server that you want to keep to yourself goes in `~/.claude.json`.

**Can I put keyboard shortcuts or a color theme in a project's `.claude/` directory?**
These have global scope only. Custom shortcuts live in `~/.claude/keybindings.json` and custom themes in `~/.claude/themes/*.json`, and neither is committed.

**Where are the notes Claude keeps between sessions?**
That feature is auto memory, stored in `~/.claude/projects/<project>/memory/`. It is also global-only and uncommitted.

**Can I use a directory other than `~/.claude`?**
Yes. The `CLAUDE_CONFIG_DIR` environment variable tells Claude Code to keep personal settings, session history and plugins in a different directory:

```bash
export CLAUDE_CONFIG_DIR=/path/to/claude-config
```